**Worked example: which Claude activity can be used for training?**

A small software company has Claude for Work on the Team plan and also calls the Anthropic API. Both are commercial offerings. Here is how Anthropic's model-training terms treat four situations.

*An engineer chats with Claude on the Team plan, and the company has not joined the Development Partner Program.* Anthropic does not use those chats to train its models. Coding sessions under commercial offerings, including the API, the Console and the Enterprise plan, are treated the same way.

*The engineer clicks thumbs down on one answer.* That is an explicit report to Anthropic, and Anthropic may use the reported material for training. An explicit opt-in to training by other means has the same effect on the materials it covers.

*The company later chooses to participate in the Development Partner Program.* Participation is the stated exception to the no-training rule for chats and coding sessions. Claude Code sessions from the program are Anthropic's example of data that customers allow it to use to improve Claude. That category is one of four training data sources that may contain personal data. The other three are publicly available Internet information, datasets obtained under commercial agreements with third-party businesses, and data from users or crowd workers.

*The engineer runs Claude Code at home from a personal Pro account.* The commercial terms described above do not answer this case. Claude Free, Pro and Max are consumer products, and Claude Code used from accounts on those plans is covered by Anthropic's separate consumer article.